Before picking a Claude API credential for server code, check whether the host issues that code a signed token saying what it is (many platforms say OIDC token). If it does, Workload Identity Federation is an option, because that method relies on a token from an identity provider. If it doesn't, federation isn't available, and the credential to use is a Developer API key, which the Claude Console lists simply as an "API key".